**How an app proves its identity when renewing a customer's token**

Your app has to authenticate itself each time it renews the access token that bills one Linked billing customer on Claude Platform (OAuth there is in beta). It does so with a JWT sent as `client_assertion`, labeled by `client_assertion_type: "urn:ietf:params:oauth:client-assertion-type:jwt-bearer"`. The JSON body also carries the app's `client_id` (a value starting like `clid_01ABc...`), the `refresh_token`, and `grant_type: "refresh_token"`, and it is POSTed to `https://auth.claude.com/v1/oauth/token`. Anthropic's Python sample loads the JWT, stripped of whitespace, from the file named in `CLIENT_ASSERTION_FILE`:

```python
def client_assertion() -> str:
    """Reads the JWT that authenticates your app to auth.claude.com."""
    return Path(os.environ["CLIENT_ASSERTION_FILE"]).read_text().strip()
```